Server clock drift and the TTL configuration, which sets how long a token lasts, are what to inspect when a Zoom Video SDK token is treated as expired straight away. This guidance comes from the Zoom plugin's Video SDK Token Contract Test Spec in Anthropic's knowledge-work-plugins repository, where it is attached to the symptom of `token expired` occurring immediately.